**Q: Now that the 5.2 versions exist, did Claude Fable 5.1 and Mythos 5.1 get shut off? Our service still has those IDs in its config.**

No, both are still served on the Claude API. Claude Fable 5.1 keeps the model ID `claude-fable-5-1`, and Claude Mythos 5.1 keeps `claude-mythos-5-1`, so the IDs in your config remain valid. They are now the previous versions of their families. For new work, prefer the 5.2 counterpart of each: `claude-fable-5-2` in place of Fable 5.1, and `claude-mythos-5-2` in place of Mythos 5.1. One condition applies to the second: Claude Mythos 5.2 is open to verified organizations only, and everyone else should use `claude-fable-5-2`.